256 characters became the longest allowed agent name in Claude Code 2.1.292, with two outcomes for exceeding it: an agent name over the cap is rejected, and a skill's or plugin file's `name` over the cap is ignored. Users who want a sub-agent to work at a particular effort level were also served by this version, through a new `effort` parameter on the Agent tool.